The documentation for version 1.0.0 of the email-agent demo, released on 2025-08-01 in the anthropics/claude-agent-sdk-demos repository, came in three pieces. A README gave setup and usage instructions. Environment configuration examples were supplied as a second item. The third was API documentation for EmailSearcher, the class in the demo's TypeScript implementation.